**The runner's check on `harness_paths`**

`harness_paths` is the entry in `_state.json`, the saved state of `/claude-api hillclimb`, that the eval runner checks at startup. It names the runner script, the grader and any other file the eval command executes, each relative to the repository. If one of them differs from its state at the user's last run with `--approve-harness`, the runner refuses to start. This gate is a change detector for the files it digests and nothing more. The actual boundary is the session allowlist for the runner command.